Devon, a dentist nearing retirement, sent a prospective advisor several files last week and wonders whether they were all looked at and what is being done with them. The "What to Expect" template in the prospect-intake skill of Anthropic's Claude for Financial Advisors plugin answers both questions in its first two sections. "What We Received" lists the files and accounts that were reviewed, in plain English; the template's example wording is "your 401(k) statement and brokerage account export." Devon can compare that list with what he sent. "What Happens Next" is a single fixed sentence: "We are now preparing your full proposal from the information you provided." It tells him that the proposal is in progress and that it is being built from his own information.